Loading the client assertion once at startup and caching it would leave a Sign in with Claude back end (Claude Platform, beta) holding an old JWT after the file rotates. The Python examples avoid this by going back to disk whenever a request to `auth.claude.com` needs the token:

```python
def client_assertion() -> str:
    return Path(os.environ["CLIENT_ASSERTION_FILE"]).read_text().strip()
```

Here `Path` comes from `pathlib`, and the path itself is supplied through the environment variable `CLIENT_ASSERTION_FILE`.